A real estate agent asks Claude for a walkthrough clip with a spoken pitch. She has not thought about a soundtrack or captions, and she would like to see which choices were made for her and change them if she disagrees.

The QuickDesign skill, from the anthropics/claude-plugins-community repository, tells Claude to surface these choices in its video plan summary as two flags the user can flip: "music: off" and "subtitles: off". They reflect the skill's default for Seedance 2.0 reference-to-video (R2V) prompts that use `--generate-audio` and contain quoted speech, which get these lines:

```
No music score. No subtitles or on-screen text.
```

To flip a flag, the agent asks explicitly for music, for example "cinematic score", or for burned captions, for example "with subtitles". Those explicit requests are the only cases in which the skill skips the lines.